Imagine an internal Rust tool whose Claude API requests must pass through a gateway guarded by the company's sign-in. The tool has to present access tokens that it obtains itself. It needs to supply only one async function that fetches a token, because the SDK client caches the result and gets a fresh one before the old token expires or once a 401 response comes back. That function is handed to the client builder's `credentials()` method in the Anthropic Rust SDK, which is in beta.